**Comparing the ways to watch a Claude Managed Agents session**

In Claude Managed Agents, a session (ID prefix `sesn_…`) is one running instance of an agent, and it keeps the conversation history and sandbox state. It is one of four core primitives, alongside the versioned agent configuration (`agent_…`), the unversioned environment (an Anthropic cloud sandbox or self-hosted) and events. Events flow both ways: `user.*` and `system.*` go from the client, and `agent.*`, `session.*` and `span.*` come back. Several tools give a view of a session.

| Tool | What it offers | Condition |
|---|---|---|
| Console session viewer | It shows a timeline minimap, a transcript grouped by model request and an Inspector panel. | Only Developer and Admin roles can use it. |
| `ant beta:sessions connect <session_id>` | It follows the session live, sends messages, interrupts, and allows or denies waiting tool calls. | It needs `ant` 1.32.0 or later and a real terminal. |
| The same command with `--web` | It opens the Console session viewer from a local server instead. | It needs `ant` 1.32.0 or later. |
| `ant beta:sessions:events stream` and `send` | These are what scripts use. | They stand in for `connect`, which needs a real terminal. |

The Console is at platform.claude.com under Managed Agents, and it also holds the session list. Its Inspector has Session, Events, Tools, Resources and Threads tabs, including cost and spend against a budget.

The `ant` CLI installs with `brew install anthropics/tap/ant`, from a release binary or with `go install`. Programs can instead use curl or the SDKs for Python, TypeScript, Java, Go, C#, Ruby and PHP. The API base is `https://api.anthropic.com/v1`, the version header is `anthropic-version: 2023-06-01`, and many examples add `?beta=true` to the URL.